# Due diligence questionnaire: adopting Linked billing on the Claude API

A software company completed this form before building on Linked billing, which lets its customers pay for in-product Claude usage through their own Claude organizations.

**Maturity of the service.** Beta. Claude Platform OAuth, the foundation for these apps, is prerelease software that might not be suitable for production. Endpoints, parameters, and behavior can change during the beta.

**Governing agreements.** Claude Platform OAuth is provided under our agreement with Anthropic, such as the Commercial Terms of Service, plus the Service Specific Terms. Creating the app in the Claude Console also means accepting the Linked Billing Beta Terms (anthropic.com/legal/linked-billing-terms).

**Who performs setup.** Someone with the Admin role in our Claude organization, for every step.

**Payment arrangement required.** Anthropic must bill us directly, by prepaid credits or invoiced billing. An organization billed through a cloud marketplace is excluded.

**Infrastructure required.** Our own identity provider, issuing short-lived tokens that let the back end prove its identity through Workload Identity Federation.

**Effect on existing API calls.** The beta header `user-profiles-billing-2026-10-01` is needed only on requests that include `billing_policy`.

**Model coverage.** Twenty models are supported:

- `claude-fable-5-2`, `claude-fable-5-1`, `claude-fable-5`
- `claude-mythos-5-2`, `claude-mythos-5-1`, `claude-mythos-5`, `claude-mythos-preview`
- `claude-opus-5-6`, `claude-opus-5-5`, `claude-opus-5`, `claude-opus-4-8`, `claude-opus-4-7`, `claude-opus-4-6`, `claude-opus-4-5-20251101`
- `claude-sonnet-5-6`, `claude-sonnet-5-5`, `claude-sonnet-5`, `claude-sonnet-4-6`
- `claude-haiku-5-5`, `claude-haiku-4-5-20251001`